# The `/code-review` command in Claude Code

Claude Code includes a local review command, `/code-review`, which you type at the prompt of the session you are already working in. Claude examines the changes on your branch, searches them for correctness bugs, and writes what it found into your conversation. The shorter `/review` is an alias and does the same thing.

```text
/code-review
```

Every plan can use the command. The review is carried out inside your own session, so its cost counts toward your plan's usage, or toward API billing, just as the rest of that session does.

In a terminal session you do not have to wait for it. Claude Code starts the review as a background subagent with a context window of its own, which keeps the review's work from filling your conversation. The findings appear once the review completes, and at that point you can ask Claude to fix them.

A finding can carry one of three severities, listed here from most to least severe:

1. **Important** is a bug that should be fixed before merging, because the change under review adds it or makes it worse.
2. **Pre-existing** is a bug that was already in the codebase and that the change leaves as it was.
3. **Nit** is a minor issue that is still worth fixing. It covers code that breaks a rule in `CLAUDE.md` and bugs that harm nobody, such as a misleading log message.

Not every severity is always shown. In the terminal, below `max` effort on Fable models and on Claude Opus 5.5 or later, pre-existing bugs and nits are hidden by default unless Claude marks them as a security problem or a `REVIEW.md` violation. The flags `--include-nits` and `--include-pre-existing` (Claude Code v2.1.339 or later) bring them back.